# Diminishing returns across the upper effort levels of Claude Fable 5.2

Raising the effort level on the Claude API lets Claude Fable 5.2 think more, and the developer pays in tokens and waiting time. The return on that spending isn't constant from one level to the next.

The step from `medium` to `high` is the well-supported one. Interactive coding, chat, and everyday knowledge work fit `medium`. Hard coding, research, agentic work, and long unattended runs fit `high`, where turns take noticeably longer to complete. On most of the coding and knowledge-work evaluations Anthropic tracks, that step improved scores, and `high` captures most of the model's capability gain. Because it also consumes more tokens and time, an application whose evals hold at `medium` should run there.

Past `high`, the gains become uneven and vary by task. The `xhigh` level illustrates the trade: on Anthropic's internal coding evaluations it raised scores slightly while using many more tokens. It's intended for the hardest long-running coding and agentic work, and only where the developer has measured an improvement. A team that suspects a multi-day refactoring agent would benefit should compare `high` and `xhigh` on that work before adopting the higher level.

The top level, `max`, has two purposes. One is finding the ceiling of what Claude Fable 5.2 can do. The other is the rare task for which neither time nor token use matters. Open-ended problems, such as scientific discovery and mathematics, are its most reasonable use. Turns at `max` are slow, and they use many more tokens than turns at `xhigh`.